**`requestTimeout: 0` in the Chat SDK × Managed Agents quickstart**

`src/main.ts`, the quickstart's Node server, switches off Node's own request timeout:

```ts
requestTimeout: 0
```

The setting is needed because the `/api/chat` response stays open for an entire research turn, which lasts minutes. Node's socket inactivity timeout is already off by default. The setting does not reach a reverse proxy or load balancer placed in front, which will reap a quiet response at its own default, often 60 seconds, and the browser then sees a network error. A deployment has to raise the proxy's idle/read timeout for that route.